On his first week as procurement lead at a food manufacturer, a new hire is told he can ask Claude directly about the company's seats. He has Claude open but cannot tell where to type that kind of question. The place is Analytics Chat, a feature of the Claude Enterprise plan for plain-language questions about an organization's usage. Reaching it takes two steps: he selects Analytics in the left sidebar, then selects the Analytics Chat tab. The feature is on by default, and he has access as long as he can see the All activity view under Analytics. Once in the tab, he asks about seats, and Claude replies with a chart, table or stat card plus a short written summary.